When paging through Claude Tag's Slack channels in the Claude API, a `page` cursor continues only a request whose `include_inherited` matches the one it came from. That parameter, set to `true`, asks for the settings that actually apply in each channel to be returned in `settings`. Such a listing ends in 503 instead of resolving values against a settings level that was unreadable. These rules belong to the beta List Slack Channels endpoint, GET `/v1/organizations/claude_tag/slack_channels`.